If a PHP process hangs while reconnecting to a Claude Managed Agents session stream, check which HTTP client is carrying the request. The session event stream is open-ended, and the buffered PSR-18 client that PHP uses by default never returns for it. The remedy is a streaming Guzzle client handed to `streamStream()` as the `transporter` request option, while every other SDK call stays on the default.

```php
$stream = $client->beta->sessions->events->streamStream(
    $session->id,
    requestOptions: ['transporter' => new GuzzleHttp\Client(['stream' => true])],
);
```